**Q: Wasn't Dispatch limited to one-off requests? I don't remember it handling anything recurring.**

It handled recurring work too. Dispatch, the feature for holding one continuous conversation with Claude across phone and desktop, was described by Anthropic with two repeating examples: you could tell Claude to automatically check your emails every morning, or to pull some metrics every week. Anthropic also said you could use it to spin up a Claude Cowork or Claude Code session for a report or a pull request. Dispatch has since been retired in Claude Cowork, per Anthropic's update of December 11, 2026.